**Comparing the Atlassian Connector's App Tools: Jira, Confluence, Teamwork Graph and Loom**

The Claude marketplace listing for Atlassian's connector, the Rovo MCP Server, names its tools one by one. Grouped by the area they serve, the app-specific tools compare as follows.

| Area | Count | Listed tools |
|---|---|---|
| Jira | 6 | `getJiraIssue`, `createJiraIssue`, `editJiraIssue`, `transitionJiraIssue`, `addOrEditJiraIssueComment`, `searchJiraIssuesUsingJql` |
| Confluence | 4 | `getConfluenceContent`, `createConfluenceContent`, `updateConfluenceContent`, `searchConfluence` |
| Teamwork Graph | 3 | `getTeamworkGraphContext`, `getTeamworkGraphObject`, `addTeamworkGraphContext` |
| Loom | 1 | `getLoomVideo` |

A further tool, named simply `search`, also appears in the list.

Jira has the largest group. Jira and Confluence each have a tool whose name begins with "get", one beginning with "create" and one beginning with "search", but they name their editing tools differently: Jira uses `editJiraIssue`, while Confluence uses `updateConfluenceContent`. Only the Jira group includes transition and comment tools. The Teamwork Graph, which the listing calls Atlassian's open, interoperable foundation, has two "get" tools and one "add" tool. Loom is represented by a single tool.

These areas line up with the core set that Claude sees directly, which consists of Jira, Confluence, Loom, Rovo Search and Teamwork Graph tools. No tool in the list is named for Bitbucket, Goals, Projects, Teams, Focus or Talent; tools for those six are additional ones that Claude can discover on demand.